**Which key mode suits a workload on EKS or Entra ID?**

A team federating tokens from EKS, Entra ID, GKE, GitHub Actions or Cloud Run into Claude Platform can normally keep the default key setting on the issuer. Like most managed providers, these support publishing standard OIDC discovery metadata on the public internet, which is what Anthropic needs in order to locate signature-verification keys on its own. In Workload Identity Federation that default is the `jwks.type` value `discovery`.